Claude Models on Google Cloud (Google managed) rewrites one character in the IDs of models earlier than Claude 4.6. The hyphen that comes before the snapshot date in the Claude API ID is replaced by `@`:

```text
Claude API ID:      claude-haiku-4-5-20251001
Google managed ID:  claude-haiku-4-5@20251001
```

The change does not apply to Claude 4.6 and later models, which use their Claude API IDs on this offering.